Kenji runs a virtual waiting room built on the Zoom Video SDK for Windows. He wants a short clip to repeat endlessly, and something audible even when no clip is available.

The `VirtualMic` class in the Zoom plugin's Send Raw Audio example, in Anthropic's knowledge-work-plugins repository, does both. `SetAudioFile()` names a PCM file, and when a read returns no data, the send loop rewinds it with `clear()` and `seekg(0)` and reads again:

```cpp
if (!hasData) {
    m_fileStream.clear();
    m_fileStream.seekg(0);
    m_fileStream.read(buffer, BYTES_PER_CHUNK);
    hasData = m_fileStream.gcount() > 0;
}
```

File reading happens only under the condition `m_fileStream.is_open() && m_fileStream.good()`. Otherwise the loop calls `GenerateSineWave(buffer, SAMPLES_PER_CHUNK, 440)`, producing a 440 Hz sine wave, the note A4. If Kenji sets no file, or it fails to open, participants hear that tone.